A dentist in his fifties has held the same investments for years. He isn't sure how well they are doing, and he wants to understand what would happen if he changed the mix before he touches anything.

The Moneytree plugin in the Claude marketplace describes a two-step path for this under "Make the most of your investments". According to its listing, a user can first see how the portfolio is performing, then explore how rebalancing, meaning a change in the proportions of the holdings, could change risk and return. The listing words this as exploring what could change, which suits someone who wants to understand the options first. The dentist connects Moneytree to Claude, which brings his finances into one place, and asks about his portfolio's performance. He then asks how a different balance could affect his risk and return.